The Smartsheet MCP Connector for Claude is an integration that lets users view, create and manage their Smartsheet work directly from a Claude conversation. It supports 36+ operations. Smartsheet launched the connector in March 2026, and according to the Smartsheet case study it recorded 1.76 million tool calls in its first 30 days, with 1,400+ organizations using it during that period.